**We replaced our signing key after upgrading self-hosted Claude Managed Agents. Could rolling back undo that?**

Yes. The old release's files can bring back an earlier signing key, and they can also bring back access that you removed. Repeat those changes in the old release's files first, and start the old release only afterward. The key deserves particular care if you use workload authorization grants (beta), where the server signs a short-lived JWT that identifies an agent and trades it for an OAuth access token: whoever holds the signing key can sign as any agent. Go through the key changes and access removals that the old files don't reflect, and apply each one before startup.